Interleaved thinking carries ZDR eligibility, where ZDR is short for zero data retention. The feature itself is the thinking that Claude does between tool calls on Claude Platform, so that later steps build on earlier results. Its eligibility comes with a qualification: restrictions apply to Covered Models, which means the model in use matters as well.